The kind of work points to the effort level on Claude Fable 5.2. A chat product, an interactive coding session, or routine knowledge work fits `medium`. A difficult coding problem, a research job, an agentic task, or a long run with nobody watching fits `high`. Expect a noticeably longer wait for each turn when picking `high` over `medium`, since effort affects turn duration along with thinking, tool calls, and tokens.